Before a shipyard's maintenance-planning agent moves to Microsoft Foundry, its lead engineer lists what it leans on today: an allowance for each long job, automatic switching to a backup model, control over reasoning blocks when chat history gets edited, and reports on prompt cache behavior.

The Foundry status of the matching Claude Platform features is mixed:

- **Task budgets** are in beta and need the header `task-budgets-2026-03-13`.
- **Server-side `fallbacks`** are not supported, so the backup switching needs a different approach.
- **Thinking block-binding controls** (`thinking.block_binding` and `input_transformations`, beta `thinking-binding-controls-2026-08-01`) are unconfirmed. If the header is rejected, strip-and-retry is the fallback.
- **Cache diagnostics** (the `diagnostics` object) are unconfirmed because the docs page doesn't list Foundry.

Unconfirmed means not verified either way, so the engineer tests cache diagnostics on a Foundry deployment before relying on them.